The Ubersuggest plugin for Claude has a competitor research capability with three parts, as its marketplace listing describes it. It finds organic competitors, meaning rivals in unpaid search results. It compares keyword overlap, and it uncovers the pages that drive those competitors' traffic. One entry in the plugin's list of tools is named `competitors`.